Someone working in Claude who has notes, a README or a chat answer written in Markdown, and who needs that text as a Word file, can paste it and get back a .docx document. The Claude marketplace plugin built for this conversion is called Markdown to Word, and its page is at claude.com/marketplace/plugins/markdown-to-word.